A support engineer at a logistics company, Tomás, is writing a lookup script for Claude agents that run on Amazon Bedrock. His ticket template has room for only one ID, the one for the individual line of work, and he wonders whether that is enough to fetch it.

Get Session Thread (Amazon Bedrock), an endpoint of the Claude API's beta Managed Agents interface, takes two path parameters, and both are strings. `session_id` is the unique identifier of the session that the thread belongs to. `thread_id` is the unique identifier of the thread to retrieve, where a thread is an execution thread within a session. Both values sit in the URL path:

```
GET /anthropic/v1/sessions/{session_id}/threads/{thread_id}
```

Tomás adds a second field to the ticket template, so that each ticket records the session ID next to the thread ID and his script can fill both positions.